**Session data that survives in other places**

Material from a self-hosted Claude Managed Agents session can outlast the session itself. Backups of the database may still hold it, logs and traces that were exported remain where they were sent, and content that the agent saved in a memory store is unaffected. Kubernetes deployments may also be left with the session's `/workspace` volume. All of these can remain after you delete the session through the API.